**I assumed an expired approval link would redirect back with an error parameter. Which one should my callback handler look for in Claude linked billing?**

None arrives, because there is no callback. In the linked billing approval flow (Claude Platform OAuth, beta), a `request_uri` expires 10 minutes after you create it and works only once. If it has expired or was already used, the approval page displays an error and doesn't send the browser back to your app.

You also hear nothing when the person simply closes the approval page, and your app can't distinguish these three cases. The remedy is identical: when the person returns to your product without a callback, create a new pushed authorization request and send them to approve again.